Disable comes first and Delete comes second when a replaced legacy workspace key is retired on Claude Platform. Disable the key on the Claude Console's API keys page (`platform.claude.com/keys/api-keys`), confirm that the integration's requests still succeed, and delete the key after that. Deleting is permanent. Disabling can be undone with **Re-enable**, except while **Allow creating new API keys** is turned off, when a key cannot be re-enabled.